An operations coordinator has an automated job that refreshes a status page each morning, and she wants it to finish without waiting for her approval. In Claude Code such a job is a routine and the page is an artifact. Version 2.1.275 changed how routine runs treat artifacts. Scheduled runs and runs started with Run now can save data to an artifact, and republish its page, without asking, provided it is an artifact the user can edit. Three cases still ask: public artifacts, first publishes and deletes. Her morning refresh therefore goes through unprompted if the page is already published, is not public and is editable by her. A run that published it for the first time would still ask.